**Go toolchain and removed identifiers for API version `2026-10-21`**

Go 1.25 is the oldest Go version supported by the Claude API Go SDK release that uses API version `2026-10-21`, so a project on an earlier toolchain must update it as part of the migration. The upgrade also calls for a search through code that uses the SDK's `vertex` and `bedrock` packages. Each loses one identifier in this release, namely `vertex.DefaultVersion` and `bedrock.DefaultVersion`.